**Allowing an action in `-p` when the conversation outgrows the classifier**

Auto mode in Claude Code falls back to manual approval when the conversation exceeds what its classifier request can hold and can't be compacted automatically. A `-p` run without a permission host has no one to answer that prompt. A PermissionRequest hook is the way to allow the action; without that approval, it doesn't run. For an action requested by a background subagent, failure is also possible, and neither the subagent nor the run stops. The error result then contains:

```text
Agent aborted: auto mode classifier transcript exceeded context window in headless mode
```